**I was reading SEP-1627 on conformance testing for MCP. Is that still the proposal to follow?**

No. SEP-1627 (Conformance Testing) has been superseded by SEP-2484, a Process-type SEP for the Model Context Protocol that was created on 2026-03-27 and reached Final status. A SEP is a numbered proposal in MCP's change process.

SEP-2484 replaced the older proposal in two ways. It accepted the MCP conformance repository as the canonical home for conformance tests, and it gave that repository a formal role in the SEP lifecycle: a Standards Track SEP that changes observable protocol behavior needs a merged conformance scenario there before it can move from `Accepted` to `Final`. SEP-2484 is preserved as a historical record of the accepted design, so later protocol changes appear in the current MCP specification and its changelog.